**My coworker and I both use Claude Code, but her / menu has commands that mine doesn't. I can't find /upgrade, and I'm on an Enterprise plan. Is my install broken?**

Probably not, because Claude Code doesn't show every command to every user. Which commands are available depends on three things: your platform, your plan and your environment. Your example is a known case, as `/upgrade` doesn't show on Enterprise plans. If you and your coworker differ in platform, plan or environment, your menus can differ as well. Typing `/` in a Claude Code session lists the commands available to you specifically.